**`include_archived` on List Memory Stores**

`include_archived` is an optional boolean query parameter of List Memory Stores (`GET /v1/memory_stores`), a beta endpoint of the Claude API. Setting it to `true` adds archived memory stores to the results. Its default is `false`, which means that a request without the parameter leaves archived stores out of the list.

```bash
curl 'https://api.anthropic.com/v1/memory_stores?include_archived=true' \
    -H 'anthropic-version: 2026-10-21' \
    -H 'anthropic-beta: agent-memory-2026-07-22' \
    -H "Authorization: Bearer $ANTHROPIC_API_KEY"
```